AWS can refuse a call to Claude in Amazon Bedrock for several reasons, best checked in sequence. An expired sign-in comes first, and `aws sso login` fixes it. Next, the role may lack permissions or the account's AWS Marketplace setup may be incomplete, which the admin should verify. Last, on an account's first call to a model such as Claude Sonnet 5, the subscription can need up to 2 minutes, so wait 2 minutes once permissions are set and retry. These refusals carry status 403, which Anthropic's Python SDK raises as `PermissionDeniedError`.